**Q: I read that the fallback model's errors are hidden from the caller. So a fallback request can never fail with a server error from the second model?**

Only two errors are hidden. With server-side fallback, the Claude API beta that hands a refused request to another model, the fallback model's 429 or 529 isn't returned: if that model is rate limited or overloaded, you receive the previous model's refusal instead.

A server error is different once the fallback model's attempt has started. The API returns it to you just as it would if you had called that model directly. The handling that you already use for server errors on direct requests therefore has to cover requests that set `fallbacks` too.